The komoot connector for Claude provides two tools, listed in the Claude marketplace under these names:

- `find_routes_by_location`
- `find_highlights_by_location`

The names match the two kinds of result the connector offers from komoot: outdoor routes for hiking, cycling, running and mountain biking, and highlights such as viewpoints, summits, waterfalls, cafés and mountain huts.